**Comparison: Student Support With Fragmented Data and With Panorama's Claude Integration**

Panorama supplies K-12 educators with AI tools built on Claude in Amazon Bedrock. Its Claude implementation has expanded to 11 states, and Anthropic's case study says it has helped districts like Boston Public Schools and Laguna Beach Unified transform student support. The case study's account allows a comparison on four points.

**Seeing the whole student.** With fragmented data, grades, assessment results and screening data sit in separate places. John Kennedy, formerly founder and CEO of Mesa (acquired by Panorama in 2023), says this makes a complete view of student performance nearly impossible. With the integration, dynamic data summaries generate personalized insights from multiple educational data sources.

**Finding connections.** Information in separate systems is disconnected. The integration lets districts identify patterns across it and detect at-risk students earlier. Its pattern recognition capability picks out trends and connections across datasets to develop targeted interventions.

**Time and planning.** Producing such insights by hand would take hours of manual analysis, whereas the integration generates them automatically. Districts can develop tailored support strategies, and a strategic recommendations capability gives AI-driven guidance to educators who are developing personalized support plans.

**Privacy.** The longstanding challenge has been to personalize support while protecting sensitive student data. The case study says that Amazon Bedrock's secure, private infrastructure, combined with Claude's security features, lets Panorama analyze student data in compliance with district privacy requirements and regulations. Kennedy says the setup addresses data security concerns "completely," so that Panorama meets its obligation to protect student information while still delivering powerful AI capabilities.